Most of a grant-writing assistant runs on Claude Fable 5.1, but a final formatting pass sends the same conversation to a Claude model that lacks preserved thinking, the feature that binds each `thinking` block to the history that produced it. The developer is about to write a branch that strips `thinking.block_binding` for that pass, fearing side effects.

On such a model, `block_binding` sent under the beta header `thinking-binding-controls-2026-08-01` is a no-op. The response remains informative, though. The Claude API runs a separate model check that decides whether the current model can read a block at all, and blocks it drops are still reported in `input_transformations` with the reason `model_binding_mismatch`.

One limit applies: the request's `thinking` type must allow the object. With `"disabled"`, sending `block_binding` is a 400 on every model.